**Q: I've got an afternoon to get a working MCP App prototype going, and honestly I'd rather not wire up every config file by hand. What's the quickest route?**

Let an AI coding agent generate it. The fastest way to create an MCP App (an interactive UI application for the Model Context Protocol) is to use an agent that supports Skills together with the MCP Apps skill, named `create-mcp-app`. A skill is a folder of instructions and resources that the agent loads when relevant, and with this one installed the agent can scaffold a complete MCP App project for you.

Manual setup is the alternative. It suits people who aren't using an AI coding agent or who prefer to understand the setup process. Either route needs Node.js 20 or higher.